A winery group's developer can see `CC-4410` in the raw response but can't work out which path leads to it, and some rows have no code at all.

In the beta Usage and Cost Analytics API report by claude.ai project and project tag (Claude Enterprise), both identifiers live inside a row's `group` object. The project ID is `group.claude_project_id`. The tag's value sits three levels under `group`, at `group.tags.claude_project.<tag key>`, which is `group.tags.claude_project.cost_code` for a tag key of `cost_code`.

With `rows` returned by the Python SDK's `client.beta.organization.analytics.cost.list(...)`, this loop reads both safely:

```python
for row in rows:
    tags = row.group.tags or {}
    cost_code = tags.get("claude_project", {}).get("cost_code")
    print(f"{row.group.claude_project_id}, {cost_code}: {row.cost.amount}")
```

The `or {}` fallback and the two `.get` calls yield `None` for a row without a value, so untagged spending prints instead of raising an error.